**Building a config validator for Claude web search. What should it catch?**

*Our customers fill in search settings through a form, and we turn that into the `web_search` tool definition for the Messages API. Which inputs get the request rejected?*

Two checks belong in your validator, because each mistake returns a 400 error.

First, domain lists. A tool definition may carry `allowed_domains` or `blocked_domains`, and a request containing both is rejected. Make the form offer one mode or the other.

Second, the country. The `country` field inside `user_location`, the object that localizes results, takes a two-letter ISO 3166-1 alpha-2 code such as `US`. The API rejects a code that it doesn't support.

This definition would fail the first check:

```json
{
  "type": "web_search_20250305",
  "name": "web_search",
  "allowed_domains": ["example.com"],
  "blocked_domains": ["untrustedsource.com"]
}
```